An overnight agent catalogs a museum's postcard collection, and every restart sends it back to the first card. The developer wants it to resume where it stopped. The Claude API's memory tool, used here with `claude-opus-5-6`, fits: Claude requests file operations under `/memories`, and the application stores the files. With the tool in `tools`, the API automatically injects this protocol into the system prompt:

```text
IMPORTANT: ALWAYS VIEW YOUR MEMORY DIRECTORY BEFORE DOING ANYTHING ELSE.
MEMORY PROTOCOL:
1. Use the `view` command of your `memory` tool to check for earlier progress.
2. ... (work on the task) ...
   - As you make progress, record status / progress / thoughts etc in your memory.
ASSUME INTERRUPTION: Your context window might be reset at any moment, so you risk losing any progress that is not recorded in your memory directory.
```

Step one instructs Claude to look for a previous run's notes. Step two has it write down status, progress and thoughts along the way. The final clause warns that a context reset can come without notice and that anything unsaved may be gone.